**I've got Claude labeling a few dozen support tickets in a prototype. Where are the best practices for real volume?**

*Experienced dev, first Claude project. It has to classify incoming requests and send each one to the right queue.*

Read Anthropic's ticket routing use-case guide. It covers best practices for using Claude to classify customer support tickets and route them at scale, which matches both halves of your requirement. It belongs to a set of in-depth production guides for common Claude use cases.

Check the title when you look for it, because a separate guide, customer support agent, also concerns support. That one is about building intelligent, context-aware chatbots, whereas ticket routing is about classification and routing.